`anthropic_beta_rbac_role` is a data source in the Anthropic Terraform provider, the public beta provider that manages an Anthropic organization and Claude Managed Agents resources as code. The data source reads a single RBAC (role-based access control) Role. It has exactly one required argument, `rbac_role_id`, a String that holds the ID of the RBAC Role to read. The schema entry is:

```
### Required

- `rbac_role_id` (String) ID of the RBAC Role.
```